# Worked example: from one rewritten paragraph to a tested Claude skill

Nadia could give Claude her editing instructions upfront, which is one way to make a skill (a set of written instructions that Claude opens for matching jobs). She takes the other way: do the work first, then have Claude capture the workflow so that she doesn't have to do it all again.

**The work.** She starts with a paragraph on RNA sample storage that opens, "It has been widely observed by a number of investigators in the field that," and continues as one long sentence. She rewrites it alone.

**The rules.** She pastes the original and her rewrite into a chat with Claude and asks, "Can you extrapolate the implicit rules I followed when rewriting this paragraph?" This is where the method pays off, since finished work shows Claude things its author would not have thought to write down. Nadia reads the rules, decides which ones she agrees with, and tells Claude what to change, drop or add. Only then does she ask for a skill that responds to "edit for clarity."

**The test.** She opens a new chat so that Claude can see neither her rewrite nor the rules, and only the skill carries over. Her memory setting is on, so she turns it off for this chat only, before sending anything. Her first message uses a different paragraph, about rising demand for a confocal microscope and a proposed three-hour booking limit:

```text
Here is a poorly written paragraph. Edit it for clarity.

[the microscope booking paragraph]
```

The exercise comes from the Claude Academy course AI Fluency for Scientists (beta).